A backend developer named Tomás is writing a service that calls Zoom Contact Center APIs, and he needs to know which credentials identify his app and where to copy them from. The contact-center skill of the Zoom plugin, in Anthropic's knowledge-work-plugins repository, names two variables as required for API/OAuth integrations. OAuth is the authorization method in which an app obtains tokens in order to call an API.

`ZOOM_CLIENT_ID` is the OAuth app identity for Contact Center APIs. `ZOOM_CLIENT_SECRET` is used for the OAuth token exchange. Tomás needs both, since one says which app is calling and the other takes part in getting the token. The two values sit in the same place: Zoom Marketplace -> OAuth app -> App Credentials. The skill also warns that OAuth secrets should stay out of client-side source control.